**Q: Binder Gauntlet runs five seeds per program and keeps the best. Couldn't one lucky seed make a shaky hit look solid?**

It can, and the PD-L1 back-test showed it. Keeping the best of five seeds hides how marginal some hits are. Natural PD-1's Protenix value rested on one seed of five, and avelumab's rested on one or two, depending on orientation. For BMS-936559's heavy–linker–light single-chain construct it rested on none, with a best ipSAE interface-confidence score of 0.46. Two binders were consistent: the de novo binder DBL2_02 and the engineered high-affinity PD-1 were placed on all five seeds by all three programs, namely ESMFold2 fast, ESMFold2 full with alignment and Protenix with alignment.